A recipe-publishing agent runs a script that expects `NOTION_API_KEY` in its environment. So far the developer has been pasting the real key into the agent's instructions.

Claude Managed Agents vaults (beta, header `managed-agents-2026-04-01`) offer the `environment_variable` credential for CLIs, SDKs and direct API calls that authenticate this way. It is keyed by `secret_name`, the variable's name. The sandbox stores only an opaque placeholder, and the real secret is substituted at egress, as the outbound request leaves. The agent never sees the value. In Python, with a `vault` created earlier:

```python
env_credential = client.beta.vaults.credentials.create(
    vault_id=vault.id,
    display_name="Notion API key for sandbox",
    auth={
        "type": "environment_variable",
        "secret_name": "NOTION_API_KEY",
        "secret_value": "ntn_your-secret-here",
        "networking": {
            "type": "limited",
            "allowed_hosts": ["api.notion.com"],
        },
    },
)
```

Two limits apply. It works for clients that send the secret value verbatim in an outbound request, so check the client's eligibility first. It is also not yet supported with self-hosted sandboxes.